The dashboard that Sofia built for her company's agent feels frozen between updates, and it loads history oldest-first when users want the latest activity on top. It runs on Claude Managed Agents through the Anthropic TypeScript SDK.

Version 0.109.0, released on 2026-06-30, speaks to both complaints. It added Managed Agents event delta streaming, where a delta is an incremental piece of an event, and it added reverse pagination. The release also brought agent overrides, vault credential injection scoping, and webhook events for agents and deployments.

A follow-up came in version 0.113.0, released on 2026-07-22, which added Managed Agents model effort, initial session events and threads delta streaming. Sofia needs 0.109.0 for event deltas and reverse pagination, and 0.113.0 or later if her dashboard should stream deltas for threads too.